"This says HTTP, but our calls are HTTPS. Will they skip the proxy?" A new hire on a wedding seating-chart tool leaves that comment under the line that configures the Claude client in Java. She adds a second question: the office proxy will soon ask for a password, so where does that go?

The line is correct as written. In the Anthropic Java SDK, a proxy of type `Proxy.Type.HTTP` also carries HTTPS requests:

```java
import com.anthropic.client.AnthropicClient;
import com.anthropic.client.okhttp.AnthropicOkHttpClient;
import java.net.InetSocketAddress;
import java.net.Proxy;

AnthropicClient client = AnthropicOkHttpClient.builder()
    .fromEnv()
    .proxy(new Proxy(Proxy.Type.HTTP, new InetSocketAddress("proxy.example.com", 8080)))
    .build();
```

The `Proxy` object supplies the hostname and port. For the password, the builder has a separate method: when the proxy needs one, the team calls `proxyAuthenticator()` on the same builder. That call is an addition to `proxy()`, which stays in place.